**`thinking: { type: 'disabled' }` and `maxThinkingTokens: 0`**

`thinking: { type: 'disabled' }` and `maxThinkingTokens: 0` are two ways of asking for no thinking in the TypeScript Claude Agent SDK. Version 0.3.300 changed how both are handled on models that can't turn thinking off: on those models, either setting began running as adaptive thinking. The change was limited to such models.

```ts
thinking: { type: 'disabled' }
// or
maxThinkingTokens: 0
```